# Native object or picture: how the `pptx` skill draws the line

A slide can hold real PowerPoint objects or pictures of them. Anthropic's `pptx` skill, part of the anthropics/skills repository, tells Claude to keep charts native when generating with `pptxgenjs`, and it names the few cases where an image is used.

Anything PowerPoint can chart goes through `addChart()`, and combo charts take an array of `{type, data, options}`. When a feature native to PowerPoint is missing from the library, trendlines and error bars being the skill's examples, Claude computes the additional series or post-processes the OOXML that was generated. It does not substitute a rendered image. Sankey, network and chord diagrams are the exception, since PowerPoint has no native form for them. A gradient is another case for an image: the library lacks gradient fills, so a gradient picture becomes the background.

A native chart needs styling, because the defaults have no title, no data labels and a dated palette. The skill's remedy is `showTitle` plus `title`, `showValue: true` plus `dataLabelPosition`, and `chartColors: [...]` taken from the deck's palette. The frame is then toned down with these options:

```js
catAxisLabelColor, valAxisLabelColor
valGridLine: { color, size }
catGridLine: { style: "none" }
showLegend: false   // single series
```

Text has to be marked correctly as well. An `addText` call with no `placeholder` needs `isTextBox: true`; without it the shape has no `txBox="1"`, and screen readers announce it as a "graphic" instead of a text box. Text boxes also carry internal padding, so `margin: 0` is set when text must line up with a shape, line or icon at the same x.